Adding a certificate authority (CA) again is one way for an Owner to end the request failures that follow a revocation on a Claude Enterprise MCP tunnel. One firm limit applies: never add a CA again if its private key could be exposed. A possible exposure is enough to trigger the rule. In that case, the remaining way to get requests working is to replace the CA.